The organization-wide tool policy in Claude Enterprise is a per-tool policy set for each connector under Organization settings > Connectors. It acts as the ceiling on connector access. For every tool, Claude compares the member's custom role grant with this policy and applies the stricter of the two. Role grants can narrow access within the policy, but they can't widen access past it.